Credentials in Claude Tag are the right addition for a service that asks Claude for a key or password. Any request that a credential matches needs no domain entry, so you don't have to pair the credential with an allow rule for those requests. Domain entries, the host allow and block rules of a Claude Tag Bundle, fit services without a credential, such as a status API. They can be managed with the Claude Tag API (beta, Claude Enterprise organizations only).